**Q:** My design references a web font and a hosted image, and neither loads in Claude Desktop on third-party (3P). Is something broken? Will links work at least?

**A:** Nothing is broken. Inside Claude Desktop, designs and decks don't load images, fonts, or scripts from the web. An exported HTML file can load them when someone opens it in a browser.

Links depend on the version. In 18.57950.0 or later, links in designs and decks open in your web browser. In 20.10192.0 or later, a link that points to another of your own designs or decks opens in Claude Desktop instead.